The Community Impact Guidelines are the part of the anthropics/claude-code-playground Code of Conduct that community leaders follow when deciding the consequences of a violation. They list four levels: Correction, Warning, Temporary Ban and Permanent Ban. According to the attribution in the repository's `CODE_OF_CONDUCT.md`, these guidelines were inspired by Mozilla's code of conduct enforcement ladder, which the file links at https://github.com/mozilla/diversity.